**Hitting the Messages API by hand from my Rust MCP client. Base URL, API version, timeout?**

The Rust Model Context Protocol (MCP) client tutorial (docs version 2026-07-28), which calls Anthropic's Messages API directly with `reqwest`, uses these values:

```rust
use std::time::Duration;

const ANTHROPIC_API_BASE: &str = "https://api.anthropic.com";
const ANTHROPIC_VERSION: &str = "2023-06-01";
const REQUEST_TIMEOUT: Duration = Duration::from_secs(120);
```

Requests go to the base URL `https://api.anthropic.com` with API version `2023-06-01`. The 120-second `REQUEST_TIMEOUT` covers each request sent to the Messages API, not a whole user query, which may involve several rounds of tool calls. The tutorial applies it when building the HTTP client, with `reqwest::Client::builder().timeout(REQUEST_TIMEOUT)`.